Passing `error.message` to `--transform-error` keeps only that field of a Claude API error response, and `--raw-output` removes its quotes. Here the `ant` CLI tries to retrieve a Claude Managed Agents agent with an ID that no agent has:

```bash
ant beta:agents retrieve --agent-id agent_011CZZVDfwpymJkThABEftc3 \
  --transform-error error.message --raw-output
```

```text
GET "https://api.anthropic.com/v1/agents/agent_011CZZVDfwpymJkThABEftc3": 404 Not Found
Agent not found.
```

The method, URL and status line still appears above the message. Both lines go to stderr, and the exit code is 1.